Under the Slop Test of the outreach-composer skill in Anthropic's small-business plugin, Claude deletes any opening compliment about the prospect's business. The file singles out "I've been following your work and I'm impressed by what you're building" as the single most recognizable opener in cold email. Its reasoning is that everyone uses that line, so the line signals a mass send.